Some options affect each other only through data values and shared state, sharing no predicate, initialization or enforcement point (a location where a security check executes). Such interactions are detected only if their influence arrives at an enforcement point, and the uncovered remainder has to be named in the results. Compile-time configuration is out of scope too; only config file and CLI options connected in code are examined. These boundaries apply to the Configuration Interaction Audit, stage 3 of the Claude Security plugin's attack-surface-analysis skill.